**Claude has access but never looks**

Operations lead Sofia asks Claude in Slack about warehouse status, and it doesn't try the internal service her admin connected and applied to the channel.

Connecting a Claude Tag gateway, the service a company runs between Claude and its systems, isn't the whole setup. Claude also has to be told the gateway exists. The place for that is the custom instructions of the scope where it's used, with a line like this:

```text
Internal APIs are behind https://gateway.example.com. Call GET /list-services there to see what is available.
```

Anthropic's sample gateway serves `GET /list-services` for exactly this purpose. If Sofia's developers built their own gateway and describe its routes in an OpenAPI document, naming that document in the instructions works as well.